The eSafety Commissioner, the Australian Government's independent online safety regulator, is a body to which a user can refer a matter. Referral instructions are linked from the Claude Help Center article "Report a Concern: Australian DIS Standard compliance", where DIS Standard means Digital Industry Standard. This route exists in addition to reporting content or making a complaint to Anthropic.